Two or three questions, and never more than three, is the size of the follow-up list Claude appends to an answer that a user should scrutinize before acting. Each is a question the user could send back to Claude, anchored to a concrete piece of the reply just written, such as a number, an assumption or a named step. This short list is called the nudge, and its definition appears in discernment-nudge, a skill in Anthropic's anthropics/skills repository on GitHub.